**Practice problems: arithmetic on Claude agent experiments**

The first two problems use Anthropic's first tau2-bench retail search, run with `hillclimb`, the Claude API skill's command for testing configuration changes against an evaluation set.

**Problem 1.** The search began with Claude Opus 5 at default effort, $0.142 USD a task. Effort `low` on that model cost $0.119, and Claude Sonnet 5 at `low` cost $0.055. Which step saved more?

*Answer.* The model switch saved more. Measured against the start, `low` effort was 17% cheaper, and Claude Sonnet 5 at `low` was 61% cheaper with 75.4% of held-out tasks passed. Dividing the rounded prices gives about 16% for the first step; the reported percentages come from unrounded costs.

**Problem 2.** Evaluation runs cost $179 USD and the search's own tokens cost $228 USD. Counting only the agent's tokens, a task went from $0.135 to $0.047. What share of the bill was the search's own tokens, and what does a month of 10,000 conversations cost?

*Answer.* The search's own tokens were $228 of $407, about 56%, more than the evaluations it ran. The monthly figure drops from about $1,350 to $470 USD.

**Problem 3.** On Anthropic's internal set of 70 physics problems, a single Claude Opus 5.5 agent was given a sentence saying that time matters and a clock showing elapsed seconds. Average time fell 14%, and time on the typical problem (the median of per-problem ratios) fell 7%. How can both hold?

*Answer.* One problem supplied the whole average saving. On it, the agent without the sentence and clock ran code for about half an hour per attempt. With that problem removed, average time is about equal with and without the changes.